`tres-upload-tx-header-validation`, a skill in the TRES Finance plugin for Claude Code, validates or fixes the header row of CSV files used for TRES bulk manual transaction and sub-transaction uploads. It documents the column order and the exact display-name columns, for example `Organizational Wallet` and not `wallet_address`. The skill is intended for uploads that fail with missing required column errors.